An organization owner retired a faulty add-on package this morning. An engineer who has had the same Code session open in Claude Desktop since yesterday says its commands still work, while a coworker's fresh chat no longer has them.

Both reports match how plugin removal works in Claude for Government. After an administrator clicks a plugin's remove icon and saves, Claude Desktop removes the plugin at its next sync of the organization's plugin list. After that sync, a new chat, task, or Code session cannot use the plugin.

One that is already open needs a further step: the member must fully quit and reopen Claude Desktop to stop the plugin there. The owner asks the engineer to do that. The owner also checks the engineer's app version, because Claude Desktop versions earlier than 1.46388.1 keep a removed plugin, hooks included, until the member removes it.